**Worked Example: A Valuation Slide with Claude for Financial Services**

Anthropic illustrates investment banking work in Claude for Financial Services with this sample prompt:

> "Build a valuation summary slide for the Meridian acquisition using the attached CIM and peer financials. Include peer median and Meridian multiples for EV/Revenue and EV/EBITDA, an implied valuation range across comps, DCF at 10-12% WACC, and precedent transactions. Show current share price vs. implied midpoint with upside, and flag where Meridian sits in the 52-week range. Format for our standard pitch book template in PowerPoint."

A CIM is a confidential information memorandum, DCF means discounted cash flow, and WACC is the weighted average cost of capital.

**The inputs.** This banker attaches the files. The offering also has pre-built data sources, including LSEG, FactSet, S&P Global (Capital IQ), Morningstar, PitchBook, Moody's, Dun & Bradstreet, Daloopa, Box, Databricks, and Snowflake, and firms can connect internal data. Anthropic says Claude cites its sources, which lets the team check the figures.

**The workspace.** Claude for Microsoft 365 runs inside Excel, PowerPoint, Word, and Outlook. There it can read formulas, build and update models, edit slides, write memos, and send briefs while the user stays in those apps.

**The split of work.** Bankers build pitch books, comps tables, and CIMs directly in PowerPoint and Excel. Claude assembles the analysis and formatting, and the banker controls the narrative and valuation calls.

**The reusable version.** Pitch books are one of Anthropic's agent templates, alongside credit memos, KYC (know your customer) screening, and fund accounting. The templates are available as plugins in Claude and Claude Code and as a cookbook for Claude Managed Agents.